**Q: I've done application security for years, but I'm hazy on how Snyk and Socket describe their AI offerings on Anthropic's Claude partner list. What does each say?**

In Anthropic's "Powered by Claude" directory, Snyk's entry describes its AI Trust Platform. It provides an AI Bill of Materials (AI BoM) for visibility into the models embedded in software, and it helps measure and mitigate risks like model jailbreaking through an AI model risk registry and strategic partnerships. Socket's entry describes malicious package detection for open-source software. It combines LLM-based code analysis with the expertise of Socket's internal research team to identify malicious code and typosquatted packages, and it monitors open-source packages continuously. Both companies are listed under Coding tools and Cybersecurity.